Samir spots a typo in his own pull request while Claude is busy with reviewer feedback. He commits the fix and, from muscle memory, pushes with `git push -u`. Soon afterward Claude is no longer following the pull request.

The flag caused it. A Claude Code watch, which is Claude's ongoing work on a pull request started by `/ship` or `/steward`, ends when you change git's settings, and both `git push -u` and `git branch -u` do that. To push his own commits while a watch runs, Samir names the remote and the branch:

```bash
git push origin <branch>
```

He can start watching again by typing `/steward` at the Claude Code prompt. One more thing affects his local commits: any that he hasn't pushed can go up with Claude's next push, so a commit on that branch may reach the pull request without a push from him.